**Pinned in one place, floating in another**

A wedding-planning app has a coordinator agent that hands work to venue and budget subagents, all sharing a skill for vendor contracts. One developer pinned the subagents to the skill's newest version number, while the coordinator asks for `latest`. Both seem to mean the same thing, yet sessions refuse to start after an upgrade from 0.17.0.

Releases of self-hosted Claude Managed Agents after 0.17.0 began requiring a coordinator and its subagents to write a skill's version identically. `latest` counts as different from the newest number.

The team picks a single value, either `latest` everywhere or the same number everywhere, and updates the agents that differ. Editing the subagents isn't the last step: the coordinator must then be pointed to the updated subagents.